**Q: I went looking for dynamic workflows in the Messages API, since that's what I normally use with Claude. Am I in the wrong place?**

You are. The API that offers dynamic workflows is Managed Agents. Support there has beta status and covers all models, and the required beta header is `managed-agents-2026-04-01`. With the feature on, the agent that a Managed Agents session runs can write a workflow, a program that runs many agents and combines what they return, and the server executes it in the background.

The Messages API does matter in one respect. Model requests from a run's threads count toward your Messages API rate limits for the model each thread uses, along with your other traffic.